**Lab exercise: break a thinking block on purpose with Claude Sonnet 5.5**

*Goal.* Claude Sonnet 5.5 has preserved thinking: the Claude API checks that the content before each returned thinking block (`system`, `tools`, earlier messages) is unchanged. This is the prefix check. When it fails and `prefix_mismatch_behavior` is unset, Claude Sonnet 5.5 may respond with a 400 error or with no error. The exercise reveals which one a request receives. It also applies to Claude Fable 5.1, Claude Opus 5.5 and Claude Haiku 5.5.

*Procedure.*

1. Start from a saved conversation containing a thinking block that Claude Sonnet 5.5 produced.
2. Edit `system`, or add one if the conversation had none. The block now fails, because the system prompt differs from when the block was made.
3. Send the conversation to Claude Sonnet 5.5 again with the beta header `thinking-binding-controls-2026-08-01`. Do not set `prefix_mismatch_behavior`.

*Record your result.*

| Observation | Interpretation |
| --- | --- |
| 400 error containing `bound to a different conversation` | The request got the error case. |
| 200 with `thinking_mismatch_allowed` entries in `input_transformations` | No error; the named blocks failed and reached Claude. |
| 200 with an empty `input_transformations` | Nothing failed, so the run is uninformative. Confirm the conversation holds a thinking block from that model. |

In the middle row, expect one entry per failing block, each shaped like `{"type": "thinking_mismatch_allowed", "path": "messages.1.content.0", "reason": "prefix_binding_mismatch"}`.

*Discussion question.* May you delete your 400 handler if you saw the middle row? No. The outcome describes the single request you sent and guarantees nothing about later ones, so production code should handle both cases.